Two analysts at a regional foundation filled in the same review sheet for one applicant and got different totals, although both had the same training. Their manager wants to understand how that can happen. The Patrick J. McGovern Foundation described a similar pattern in its Claude Enterprise case study. Before Grant Guardian, its Claude-based tool for reviewing nonprofit finances, the foundation used an Excel-based process in which staff were trained to extract specific financial metrics. Edge cases still forced individual judgment calls. Nick Cain, Vice President of Strategy & Innovation, recalled staff noticing a different date cutoff and doing back-of-the-envelope math to adjust a number. "That was reasonable, but the next person wouldn't necessarily make the same decision," he said. The foundation now applies standardized logic to every financial review.